**Q: I'm adapting the clinical-note-extract skill from anthropics/healthcare, and one of its extraction rules feels too strict for my project. I'm guessing the intended answer is to leave the rules alone. Right?**

In most cases, yes. The skill's `failure-modes.md` file calls itself "the evidence catalog" and says to read it when deciding whether a rule can be relaxed for a use case. It also gives its own expected verdict in parentheses: "usually: no". The file lists eight failure modes alongside the rule that prevents each, and it says those failures were observed and measured in real chart-abstraction work at academic medical centers. Before loosening a rule in `rules.md`, look up the failure it blocks in that catalog.